A film production studio keys its table of cloud conversations with Claude on the owner's email address. After a shoot wraps and crew members leave, inserts begin to fail because the email arrives empty.

This follows from how the Compliance API describes ownership. A remote session (one returned by `GET /v1/compliance/apps/sessions/remote` for a Claude Enterprise organization) belongs to a user or to an agent, never to both. On a user-owned session, `user` holds the owner's `id` and `email_address`, while `agent_id` and `started_by_user` are `null`. The `email_address` is `null` when the user is no longer a member of an organization that the key can read.

```json
{
  "user": { "id": "user_01WxYzAbCdEfGhJkMnPqRsTu", "email_address": null },
  "agent_id": null,
  "started_by_user": null
}
```

The developer keys user-owned rows on `user.id` and makes email optional. The Compliance Access Key needs the `read:compliance_user_data` scope.